Before approving a logistics company's routing agent for wider use, an engineering manager named Tomás asks three questions. Can it consult another model? Can it start helper threads? Can it kick off longer planned runs?

For a Claude Managed Agents agent, the `anthropic_beta_agent` data source in the Anthropic Terraform provider (public beta) answers all three in one block, `multiagent.multiagent_20261001`. It has three read-only attributes:

- `advisor`: whether the session's primary thread can consult an advisor model.
- `subagents`: whether the agent can spawn session threads.
- `workflows`: whether the agent can start workflow runs.

One output shows him the whole block:

```hcl
data "anthropic_beta_agent" "routing" {
  agent_id = var.agent_id
}

output "multiagent_capabilities" {
  value = data.anthropic_beta_agent.routing.multiagent.multiagent_20261001
}
```

All three values are read-only, so the data source reports them and Tomás cannot set them there. If the agent is single-threaded, `multiagent` is null.